Advance, read the item, check for an error: a Go orchestrator consumes self-hosted Claude Managed Agents work items in those three steps, starting a container for each session item.

```go
for poller.Next() {
    item := poller.Current()
    _ = item // start a container for this item
}
err := poller.Err()
```

When the launched container owns the stop call, automatic stopping is disabled with `AutoStop: param.NewOpt(false)` in the options struct. The `poller` value itself comes from the Go SDK call `environments.NewWorkPoller(ctx, client, environments.WorkPollerOptions{...})`.